**Should my app create a new session when the gateway token can't be fetched? Writing error handling for a self-hosted Claude Managed Agents server.**

There's no need to. When the server uses the `oauth_exchange` credential supplier and either the assertion callback or the OAuth token endpoint fails, the current turn ends, but the session stays usable.

Your app sees the failure as a `session.error` event of type `model_request_failed_error`. For the cause, go to the server log and search for a line that contains this text:

```text
credential supplier failed
```

That line gives the reason. Once the callback or token endpoint works again, you can keep using the same session.